Programmatic tool calling, the Claude API feature in which Claude writes code that calls your tools from a code execution container, supports conditional tool selection. The script calls one tool, parses the result and branches to decide which tool runs next. The feature requires code execution tool version `code_execution_20260120` or later. In this Python example, all three functions are custom tools, and the size reported by `get_file_info` determines the second call:

```python
path = "/tmp/example.txt"
file_info = json.loads(await get_file_info({"path": path}))
if file_info["size"] < 10000:
    content = await read_full_file({"path": path})
else:
    content = await read_file_summary({"path": path})
print(content)
```